**We're on Claude Platform on AWS. Does the work item heartbeat call still use api.anthropic.com with a bearer API key?**

No. On Claude Platform on AWS, the beta Record Heartbeat endpoint for self-hosted sandbox environments lives on a regional `aws-external-anthropic` host, and the request is signed with SigV4 using your AWS credentials. It also carries a session token header and a workspace ID header:

```bash
curl https://aws-external-anthropic.$AWS_REGION.api.aws/v1/environments/$ENVIRONMENT_ID/work/$WORK_ID/heartbeat \
    -X POST \
    -H 'anthropic-version: 2026-10-21' \
    -H 'anthropic-beta: managed-agents-2026-04-01' \
    --aws-sigv4 "aws:amz:$AWS_REGION:aws-external-anthropic" \
    --user "$AWS_ACCESS_KEY_ID:$AWS_SECRET_ACCESS_KEY" \
    -H "x-amz-security-token: $AWS_SESSION_TOKEN" \
    -H "anthropic-workspace-id: $ANTHROPIC_AWS_WORKSPACE_ID"
```

The call maintains the lease on the work item, and the pre-built environment worker in the SDKs and CLI normally issues it automatically.